**Let people know they can talk to Claude** is a row on the Claude Tag admin page at `claude.ai/admin-settings/claude-tag`. It sends the direct messages in which Claude helps members of the paired Slack workspace get started. Selecting **Notify members now** on the row and confirming sends them, and the row reads **Members notified** once they have gone out. Organizations that paired a whole Slack Enterprise Grid don't have this row.